**What separates a parent organization owner from a parent organization admin in Claude Enterprise?**

The difference is control over role assignments. Both roles come with centralized management, the Claude Enterprise feature that gives the parent organization (the entity representing a company across its Claude Enterprise and Claude Platform organizations) a console at admin.claude.com. A parent organization owner can manage everything at the parent level, and that includes deciding who holds the owner and admin roles. A parent organization admin can manage all the same things apart from those role assignments. Anthropic announced both roles with centralized management on November 5, 2026.